`limit` and `page` control pagination on `GET /v1/organizations/analytics/skills`, the Claude API's beta Get Skill Usage endpoint (Claude Enterprise, `read:analytics` scope). `limit` sets the number of results per page, from 1 to 1000, with a default of 100. `page` takes an opaque cursor copied from the `next_page` field of a previous response. In this example, `{next_page}` stands for that copied value:

```http
GET /v1/organizations/analytics/skills?limit=500&page={next_page}
```